When a test fails strangely, a mobile developer likes to post the stack trace on a paste site and send the link to a teammate. He wants Claude Code to do that step for him in auto mode, the mode in which a classifier reviews tool calls instead of showing routine permission prompts.

The classifier treats public paste and gist services as outside the trust boundary until one is named. The place to name one is the Internal sharing / snippet hosting entry of `autoMode.environment`, the list that tells the classifier which destinations are trusted. He writes the entry as plain prose in `~/.claude/settings.json`, keeping `"$defaults"` so that the default entries remain:

```json
{
  "autoMode": {
    "environment": [
      "$defaults",
      "Internal sharing / snippet hosting: paste.example.com"
    ]
  }
}
```

He then runs `claude auto-mode config` to check that the entry appears.